**One command that can't move to Bedrock**

Kwame is porting a deployment script so that it runs against Amazon Bedrock. The script calls several commands of the `ant` CLI, the Claude Platform's official command-line tool, and one of them is `ant beta:worker`. He hopes that exporting `ANTHROPIC_BEDROCK_REGION` is the only change required.

That line cannot come along: `ant beta:worker` is not supported on Amazon Bedrock. Switching to a different cloud route won't help either, since the command is also unsupported on Google Cloud, Claude Platform on AWS and Claude in Microsoft Foundry.

Much of the rest of his script does work on Bedrock. `ant messages create` runs with a Bedrock model ID such as `us.anthropic.claude-sonnet-5-6`, the `beta:bedrock:*` commands such as `ant beta:bedrock:agents list` run there, and `ant apply` manages agents and memory stores.